**I've done billing at a small firm for years, and the part I dread is checking bills before they go out. I gather the Referent plugin for Claude has something for that stage, before the client sees an invoice. Right?**

Yes. The Referent plugin's billing-prep skill is built for that point in the process: it assembles and reviews a pre-bill in Referent before an invoice goes to a client. Its work includes gathering unbilled time and disbursements, auditing the narratives, and flagging entries that are candidates for write-off. Claude reaches the firm's Referent workspace over MCP through the plugin's connector to mcp.referent.law.